**Q: Once I have backbones in binder-gauntlet, I gather that assigning sequences to them is quick and cheap. Have I got that right, and what does the step use?**

You have. Sequence design, step 2 of binder-gauntlet in Anthropic's life-sciences repository, is a light GPU step that typically takes seconds to a few minutes per batch. It is cheap enough to share a run with backbone generation.

The step runs ProteinMPNN or SolubleMPNN, both from the LigandMPNN code base, over the whole `backbones/<batch>/` folder. The target chain stays fixed, and each backbone gets a few sequences. Two things come out: `sequences/<batch>.fasta`, and a table that maps each sequence id to its backbone.